**Worked example: turning an MCP Discord thread into a decision record**

Contributors to the Model Context Protocol (MCP) have been comparing two designs in a working group channel on the MCP Contributor Discord, and they are converging on one. This is the moment to act, because Discord is not the project's record. A thread heading toward a technical or governance decision must move to a GitHub Discussion.

**Choosing where the write-up lives.** There are two valid homes: a Discussion with the `notes` label, or the pull request of the Specification Enhancement Proposal (SEP) concerned. Suppose the design is proposed as a SEP. It then exists as a pull request to `seps/` in modelcontextprotocol/modelcontextprotocol. It is not a GitHub issue, since Issues in that repository are reserved for reproducible bugs, scoped documentation tasks, and CI and release tasks, filed through the issue forms. When the Core Maintainers reach an outcome on the SEP, that outcome is written up in one of the two homes like any other decision.

**Filling in the record.** Five items must be named. One way to lay them out is:

```text
Who decided:        <the deciders>
Context:            <the problem that prompted the decision>
Options considered: <design A, design B>
Rationale:          <why one design was chosen>
Next steps:         <what happens now>
```

A note that says only "we chose design A" omits most of this.

**Recording it a second time.** If the decision changes the MCP specification, it is also recorded in the changelog. A change to process is recorded in the MCP community pages instead.